Seeing the capabilities and controls it needed was what won over a holdout team at Carvana, the online car retailer, according to SVP of Engineering and Analytics Alex Devkar. That group, the wholesale platform team, had earlier chosen not to use the company's homegrown Slack bots. Devkar said in Anthropic's case study that the team could then adopt with confidence, and the product it went all in on was the Slack-based AI agent Claude Tag.